A bootcamp instructor shows students a generated query on the projector, but in plain black text the commands, table names and values blur together.

The data-explorer template in the Playground plugin for Claude Code, which builds self-contained HTML explorers called playgrounds, renders its preview as syntax-highlighted output. It uses `<span>` tags with color classes chosen by token type. This is its example function:

```javascript
function renderPreview() {
  const el = document.getElementById('preview');
  // Color-code by token type
  el.innerHTML = sql
    .replace(/\b(SELECT|FROM|WHERE|JOIN|ON|GROUP BY|ORDER BY|LIMIT)\b/g, '<span class="kw">$1</span>')
    .replace(/\b(users|orders|products)\b/g, '<span class="tbl">$1</span>')
    .replace(/'[^']*'/g, '<span class="str">$&</span>');
}
```

`renderPreview()` finds the `preview` element and sets its `innerHTML` to the result of three chained regex `.replace()` calls on `sql`. SQL keywords are wrapped in class `kw`, the table names `users`, `orders` and `products` in class `tbl`, and quoted strings in class `str`. Each class can carry its own color, which lets the students tell the three kinds of token apart.